**Q: I'm setting up a file-access MCP server so it can read my code. Pointing it at my home folder seems easiest, since all my projects live there. Okay?**

Never give it your home directory. A filesystem-oriented local Model Context Protocol (MCP) server should get the narrowest root that works, meaning a specific project directory passed explicitly through the server's configuration or its tool parameters. Since this server's job is reading code, mount or grant that directory read-only; the same goes for servers that read documents. When in doubt, the default is one project directory, read-only. A configured directory binds only well-behaved servers, so enforcement still requires a sandbox or container.